An application-set time limit bounds the wait that follows an `end_turn` response when async tool calls are unfinished on the Claude Messages API. These are calls that the application answered with `status: "running"` and will complete later. The API measures no timeout, so the application picks the limit and makes it longer than its slowest tool takes. Once the limit passes, the application ends the running calls with `failed` results. Such a result only tells Claude that the call has ended, and the application's own code must stop the work.